**Our team's news is scattered across chat, docs and meetings. Where does the internal-comms skill tell Claude to look when it writes a 3P update, and how does it pick what matters?**

The 3P (Progress, Plans, Problems) guide in Anthropic's anthropics/skills repository tells Claude to pull from available tools whenever possible, and it names four, each with a signal of importance. In Slack, Claude looks for team members' update posts, ideally in large channels with lots of reactions. In Google Drive, it looks for docs written by critical team members that have many views. In email, it looks for messages with many responses or a lot of relevant content. On the calendar, it looks for important non-recurring meetings, such as product reviews.